`tool_decision`, one of Claude Code's OpenTelemetry events, records the permission outcome of a Model Context Protocol (MCP) tool call. It shows whether the call was allowed or denied, and whether the decision came from config, a hook, or the user. Setting `OTEL_LOG_TOOL_DETAILS=1` adds a `tool_parameters` payload containing `mcp_server_name` and `mcp_tool_name`, which name the server and the tool that the decision applied to.